One big token number wasn't enough for a mobile developer who wanted to see how much of her input was reused from cache and how much was fresh. In a Claude Code status line script, the program that reads session JSON on stdin and prints a bar at the bottom of the terminal, the combined totals merge those counts. The `context_window.current_usage` object separates them into four fields: `input_tokens` (input tokens in the current context), `output_tokens` (output tokens generated), `cache_creation_input_tokens` (tokens written to cache) and `cache_read_input_tokens` (tokens read from cache).

```bash
input=$(cat)
FRESH=$(echo "$input" | jq -r '.context_window.current_usage.input_tokens // 0')
HITS=$(echo "$input" | jq -r '.context_window.current_usage.cache_read_input_tokens // 0')
echo "fresh: $FRESH cached: $HITS"
```

The `// 0` fallback covers the times when `current_usage` is `null`, such as before the first API response.